**What numbers belong in "Peak tokens per minute"?**

*I'm filling out the Request higher limits form in the Claude Console for Claude Models on Google Cloud (Anthropic managed). My plan was to paste our daily token totals, cache reads and all. We also need two models at different volumes. Fine?*

Daily totals are the wrong measure. Enter your peak tokens per minute, separately for **Input** and **Output**. Subtract tokens read from the cache from the **Input** figure, because for most models they don't count toward input-token limits.

The pair of numbers you enter applies to each model selected under **Which models?**. When one of your models needs different figures, write them in the next field, **What are you building, and why do you need higher limits?**, alongside your use case. Rough estimates are fine.